Keeping an API key out of Java code is the advised practice when developing locally against Claude Platform. A developer can set `ANTHROPIC_API_KEY`, set `ANTHROPIC_AUTH_TOKEN`, or sign in through the Anthropic CLI with `ant auth login`, which leaves a profile behind. The Anthropic Java SDK call that accepts any of these credential sources is `AnthropicOkHttpClient.fromEnv()`.

```java
import com.anthropic.client.okhttp.AnthropicOkHttpClient;

// No key appears in the code
var client = AnthropicOkHttpClient.fromEnv();
```